Two automatic retries, the default after a Claude fast mode `429` rate limit error, may not suit every application, so the count is adjustable in the Anthropic SDKs. The name to look for depends on the language. Go developers use `option.WithMaxRetries()`, Rust developers `.max_retries()`, Java developers `.maxRetries()`, and C# developers `MaxRetries`. PHP and TypeScript share the name `maxRetries`. Python calls it `max_retries`, shown here allowing a single retry:

```python
client = anthropic.Anthropic()

message = client.with_options(max_retries=1).messages.create(
    model="claude-opus-5-5",
    max_tokens=1024,
    speed="fast",
    messages=[{"role": "user", "content": "Hi"}],
)
```